**My agent is asking to run a tool against the wrong directory. If I just refuse, how will it know what to fix?**

Refuse with a reason attached. In `ant beta:sessions connect`, the `ant` CLI's terminal view of a Managed Agents session, a call awaiting approval turns the input line into **Allow tool call?** with three choices: **Yes**, **No**, and **No, and tell the agent why**. Take the third and type something like "use the staging folder instead". The CLI sends a `user.tool_confirmation` event and puts your text in its `deny_message` field.

You get this prompt under two conditions: the call falls under the `always_ask` permission policy, or it falls under `auto` and no determination was made.